When claude.ai says an account can't choose a username right now, or shows no way to start a profile, there are two likely places to look: the person's plan and any organization they belong to. Either one may not support Claude usernames, the public @names that are in beta on Ultra plans. Some people are prompted to move to their personal account; the fix in that case is to switch accounts and attempt the Claude profile setup again.